**Our infrastructure lives in our own cloud account, not a physical server room. Does "self-hosted" Claude Managed Agents cover that, and is there a signup button somewhere?**

A cloud account qualifies. Self-hosted Claude Managed Agents means running Managed Agents on infrastructure that belongs to you, whether that is a cloud account or an on-premise data center. Two things move to your side: the service (the API, agent loop, and storage) and the sandboxes, which are the isolated workspaces where an agent's tools run. The model runs at Anthropic or at a provider that you choose.

Access comes by request, so contact your Anthropic account team. If you belong to a Claude Console organization that already has access, sign in to the Claude Console and switch to that organization.